# Walkthrough: driving a local Claude Code session from your phone

Remote Control connects the Claude app for iOS or Android to a Claude Code session on your own computer. Commands run there and files are read and written there, while the phone sends instructions. Use it when a task relies on your local filesystem, tools or MCP servers.

**Make the session reachable.** To begin a session for Remote Control, run this on the computer:

```bash
claude remote-control
```

For a session that is already open, type `/remote-control` inside it.

**Connect the phone.** The terminal can display a QR code for you to scan. Alternatively, open the Claude app, tap **Code** and choose the session from the list.

**Send attachments.** Anything you attach in the app reaches the local session, by one of two routes. Photos become part of your message, so Claude sees them directly. Claude Code also stores each photo under `~/.claude/uploads/` and tells Claude where it was saved, which lets Claude copy the image into files it creates. Other kinds of files are downloaded to your machine by Claude Code and handed to Claude as `@` file references.

**Get told when to look.** While Remote Control is active, Claude can push a notification to the phone when a long-running task ends or when it needs you to decide something. You can request one in the prompt:

```text
notify me when the tests finish
```

Two toggles in `/config` cover these mobile push notifications.